**Working with IObjectSpace in XAF**

Calling `CommitChanges`, handling the ObjectSpace events `Committing` and `Committed`, and performing create, read, update, and delete (CRUD) operations on objects are all business logic tasks in a DevExpress eXpressApp Framework (XAF) application. The Claude marketplace plugin Dx Xaf has a skill that implements this kind of work through `IObjectSpace`, and it is listed as `devexpress-xaf-business-logic`.